**Inclusion error and exclusion error, compared**

An inclusion error keeps a Claude model tier in the model × effort cost grid when it did not belong; an exclusion error removes one that did. The first costs little: the tier is probed at its cheapest cell, and a failure there prunes a whole effort column. The second is silent, and only the on-fail extension trigger, which probes the tier held above the grid at low effort, can catch it. Given that imbalance, a tier in doubt remains in the grid.